**Q: I'm new to the Anthropic Python SDK. I saw a `speed` field in someone's Messages usage output. When did that show up, and is there a matching request option?**

Both arrived together. Version 1.15.0 of the Anthropic Python SDK, released on 2026-10-15, added the `speed` parameter to Messages and added `usage.speed`, the `speed` field under `usage`. The same release made a second, separate addition: `between_tools` joined the thinking types listed in model capabilities. All three names (`speed`, `usage.speed` and `between_tools`) date from the 1.x line, six days before version 2.0.0, so 1.15.0 is the minimum version to look for when you check your install.